Failure handling in Inference hooks offers a Claude Enterprise organization two outcomes: block the request, or let it proceed without inspection. The setting takes effect when the AI security server, the HTTPS service that returns allow or deny verdicts, is unreachable, returns an error, or doesn't respond within the timeout. It also governs every request after sustained failures attributable to the server trip the circuit breaker, when Anthropic stops contacting the server. The breaker can reset automatically once the server returns verdicts again.